The help desk at a design agency keeps getting the same ticket. Since IT pointed the Claude Office add-in at the agency's own cloud, staff who open it in Word can't find a way to sign in with Claude.ai. Dele, who answers these tickets, wonders whether something broke.

Nothing did. When any enterprise config key is present, the add-in sends users to the enterprise connection screen and hides the **Back** button that leads to Claude.ai sign-in. This corresponds to `allow_1p=0`, which is the default.

If the agency wants both routes available, the administrator regenerates the manifest, using `/claude-for-msft-365-install:manifest`, with this key added:

```bash
allow_1p=1
```

Users still land on the enterprise connection screen, but the **Back** button is kept.